**Q: To be thorough, I was going to add a domain entry in Claude Tag for every host we use, including the ones that already have credentials. Any harm in doubling up?**

There can be. Domain entries are meant for hosts that Claude calls without a key, such as a public API, and an entry attaches no credential to the requests it allows. A host that needs a credential belongs in a connector, where requests matching the allowed websites pass with the credential attached.

Leave out any host that a federated connection covers. A domain entry can take priority over a federated connection, which can make Claude's requests go out with no token. If you already added one, its menu under the bundle's **What's in it** has **Remove**.